**How fast is Claude Tag deletion? And what about backups?**

When an action in Slack or in your Claude admin settings deletes Claude Tag data, such as disconnecting a workspace, deletion begins right away and finishes in the background. The data therefore isn't necessarily all gone the moment you take the action.

Backups follow their own timing. Once data has been deleted, copies can remain in routine backups for a limited period before they age out. That holds whether the deletion came from one of those actions or from **Retention period for Claude Tag sessions**, the Enterprise plan setting that deletes inactive sessions.